Handing over an astronomy club's stargazing-forecast bot, the outgoing developer leaves a to-do list. One item says to strip permissions from every identity in the Google Cloud project that no teammate remembers creating.

Before anyone does that, one identity needs an exception. The bot calls Claude Models on Google Cloud (Anthropic managed), which requires the `claude.googleapis.com` service on the project. Enabling that service creates a service agent for the project, so the agent exists without a teammate having made it by hand. Its role grants must stay. Removing them stops Claude Models on Google Cloud (Anthropic managed) from working in that project.

The new maintainer can still review the grants the club made itself, such as `roles/claude.user` for the bot's service account or `roles/claude.admin` for former members, while leaving the service agent's grants untouched.